**Q: Once Claude Enterprise is live, how do we tell whether our setup choices worked? And where does data retention fit in the planning?**

Both belong to Visibility, the last of the five decisions in a Claude Enterprise rollout. Visibility settles what your company can measure and how long data is kept. It's also how you measure the outcomes of the other four decisions: Structure & Identity, Access, Governance, and Spend. One caution on the retention half: you can change the retention period whenever you like, but conversations already deleted under a shorter window can't be brought back, so treat that setting with extra care.